**Comparison: Reported Results at Five Claude Customers**

Anthropic's Claude enterprise solutions page presents results from large customers. The figures below are the ones Anthropic reported. Four of the five companies use Claude Platform, Anthropic's route for building on the Claude API, and one uses Claude Managed Agents, part of the infrastructure for shipping production-grade agents.

| Customer | Industry, region | Product | Reported result |
|---|---|---|---|
| Allianz | Insurance, EMEA | Claude Platform | 90% week-over-week growth in company-wide deployment, with rapid global adoption |
| Slack | Software, North America | Claude Platform | 97 minutes per week saved by the average user through summarization and recap features |
| Moody's | Financial services, North America | Claude Platform | Credit memo prep cut from 40 hours to 2 minutes (1,200× faster) with Claude-built agents |
| A transportation company | Transportation, North America | Claude Platform | 87% reduction in customer support time; teams 30% more accurate |
| A software company | Software, North America | Claude Managed Agents | 97% reduction in prototyping time; 30+ concurrent agent tasks from a single task board |

The figures measure different things. Allianz's number tracks adoption, Slack's is weekly time saved per user, and the Moody's figure covers one task.

Customers added their own accounts. Slack said that close collaboration with Anthropic sped up prototyping and model testing for its Engineering and Product teams. The software company described 12 hours of prototyping shrinking to about 20 minutes. The transportation company said that it saved millions and put the money into upskilling customer support agents.